**`url_policy=None` and `urlPolicy: null`**

`url_policy=None` in Python, or `urlPolicy: null` in TypeScript, makes the beta SDK browser toolset refuse every `navigate` to a URL. The behavior ensures that an empty value read from your configuration can't leave URLs unchecked by accident. TypeScript treats `undefined` differently: it leaves the option unset, just as if you hadn't passed it, and then the SDK checks no URL. Here `MyBrowser` is your `BetaAbstractBrowserToolset20260801` subclass and `backend` its browser object.

```python
browser = MyBrowser(backend, url_policy=None)  # every navigate to a URL is refused
```